After each trade show, a sales coordinator named Kwame returns with a stack of business cards. He has asked a freelance developer to add a button to his team's lead tracker that asks each person to connect on Zoom chat. The developer needs the right permission for that one call.

The Zoom Team Chat endpoint for this is "Send new contact invitation", the only entry under Invitations in the granular OAuth scopes reference of the Zoom plugin for Claude, which lives in Anthropic's knowledge-work-plugins repository. That reference pairs each endpoint with its scopes, the permission strings an OAuth app uses, and it lists two for this endpoint: `team_chat:write:contact_information` and `team_chat:write:contact_information:admin`. The scope name says `contact_information` rather than anything about invitations, so the developer should look it up by endpoint name and copy the string exactly.